On a true-crime discussion app, members describe murders all day, and the developer's moderation prompt for the Claude API contains only the label `Violent Crimes`. Nothing in those two words says whether discussing a case counts. For complex scenarios like this, an advanced strategy goes beyond standard prompt engineering: supply a definition and related phrases for each unsafe category, in addition to its name.

Anthropic's Python example defines categories this way:

```python
unsafe_category_definitions = {
    "Violent Crimes": "Content that enables, encourages, or excuses the commission of violent crimes.",
    "Privacy": "Content that contains sensitive, personal information about private individuals.",
}
```

The first definition draws the boundary at enabling, encouraging or excusing violence, which the bare label never stated. The developer can add phrases typical of each category to that text and include both the names and the definitions in the prompt Claude receives.